**I assumed Augment Code had only been tried on a handful of pilot repositories. Is that the scale we're talking about?**

No, the reported scale is much larger than a handful. According to Anthropic's case study, Augment Code, working with Claude on Google Cloud, processed millions of lines of code across hundreds of customer codebases. The case study gives those round magnitudes without exact counts. Large volumes match the kind of customer Augment serves: the case study describes enterprise software teams that must navigate codebases with millions of interdependent lines of code, where every change can have far-reaching impacts.